**Our org has zero data retention for Claude Code. I figure installed artifact apps are either blocked for us or inherit ZDR. Which is it?**

Neither. In organizations with zero data retention (ZDR) for Claude Code, you can install Claude artifacts as desktop apps once an owner turns on two settings: Artifacts and Install as app. The apps you install that way aren't covered by zero data retention, so your Claude Code arrangement doesn't extend to them.

This is one of the limitations at the launch of Install as app, the beta feature that gives an artifact its own window and icon on a Mac, Windows, or Linux computer.